**The Outputs and Context panels in Cowork**

The Outputs panel and the Context panel are sidebar panels in Cowork, a workspace in Claude, and they help track a task's progress. Outputs shows the files that Claude creates as they are generated; in a bank reconciliation, a journal entries spreadsheet is one example. Context shows which source files Claude is referencing.